While writing onboarding notes for her team, Hana, a technical writer at a logistics company, notices that Anthropic's Python library for building agents appears with two spellings, and she wants to know which one is correct.

Both are, in different places. The Python Claude Agent SDK is imported under the name `claude_agent_sdk`, spelled with underscores. Its pip package name is `claude-agent-sdk`, spelled with hyphens. The README of the Agent SDK Development Plugin (agent-sdk-dev) shows both forms in its entry on Python import errors: the problem is described as being unable to import from `claude_agent_sdk`, and the installation check uses the hyphenated name:

```bash
pip show claude-agent-sdk
```

Hana's notes should therefore use underscores when they refer to the import in Python code and hyphens when they refer to the pip package.